A code-scanning agent may be asked about one file in the morning and an entire repository in the afternoon. On Claude Managed Agents (beta) with dynamic workflows turned on, only the second request merits a workflow run, where multiple agents share the work and each one uses tokens. The agent learns where the boundary lies from its system prompt, which names both sides in the terms of its domain:

```text
When you're asked to scan a whole repository, start a workflow run. Look at one or two files yourself, without a run.
```

Checking many sources and reviewing more than a few contracts are other typical run-sized tasks.